**Design note: the credential behind the Claude Tag Stripe connector**

This note follows the Stripe key through a Claude Tag deployment: whose it is, where it is entered, and where it is applied.

**Whose credential it is.** The credential is Claude's own. When Claude talks to Stripe through this connector, it does not borrow the credential of any person.

**Where it is entered.** The connect form for Stripe has two fields. **Claude's secret key** holds the key that was created in Stripe. **Allowed websites** arrives already set to `api.stripe.com`, so the key is the value the admin has to bring.

**What the first field accepts.** Its label can suggest that only the account's full secret key will work. That reading is mistaken. The label names the field and says nothing binding about key type, so a Stripe restricted key can be entered there. A restricted key with read-only resource permissions is the kind to use.

**Where it is applied.** The job of attaching the credential falls to the Agent Proxy. It injects the Stripe key at the network boundary, a point that lies outside the sandbox.

| Question | Answer |
| :- | :- |
| Whose credential? | Claude's own, not a person's |
| Which form field? | **Claude's secret key** |
| Is a restricted key accepted? | Yes |
| Which host is preset as allowed? | `api.stripe.com` |
| What injects the key? | The Agent Proxy, outside the sandbox |